To keep costs low, a music-catalog company built a cheap tagging helper with few tools and listed it for its lead agent. Some tagging work still ended up running on the lead's own, pricier model.

Listing workers does not confine a Claude Managed Agents (beta) coordinator to them. `inline_agents` is on by default, so the coordinator can also define agents of its own, which use its model and all its tools. When the roster exists to pin cheaper workers or narrow tool sets, disable `subagents.inline_agents`. With dynamic workflows on, do the same under `workflows` and list the workers in `workflows.predefined_agents`. In Python:

```python
multiagent = {
    "type": "multiagent_20261001",
    "subagents": {"type": "enabled", "predefined_agents": [tagger.id],
                  "inline_agents": {"type": "disabled"}},
    "workflows": {"type": "enabled", "predefined_agents": [tagger.id],
                  "inline_agents": {"type": "disabled"}},
}
```

Workflows are on unless `workflows` is `{"type": "disabled"}`, so that half of the block is easy to overlook.